The accessibility-review skill in Anthropic's Design plugin (knowledge-work-plugins repository) runs a WCAG 2.1 AA audit and names several trigger phrases in its description: "audit accessibility", "check a11y" and "is this accessible?". It is also meant to activate when a design is being reviewed before handoff for color contrast, keyboard navigation, touch target size or screen reader behavior.